Existing thinking blocks, which record Claude's reasoning from earlier turns, may stay in a conversation that is handed to a different Claude model or a different platform. The one condition is that they are sent unchanged. The receiving model may be unable to read a given block. In that case the API drops the block, and the developer is not billed for it.